**So I want to take just one number off a Zoom Phone auto receptionist. A colleague told me that if I leave the number's ID out of the DELETE path, it removes all of them. True?**

Your colleague is correct. In the Zoom Phone API, DELETE on the `phone_numbers` path of an auto receptionist unassigns all its phone numbers. To unassign a single number, add `{phoneNumberId}` to the end of the path. POST on the `phone_numbers` path assigns numbers. The Phone reference in the Zoom plugin for Claude gives the operation IDs as `assignPhoneNumbersAutoReceptionist`, `unassignAllPhoneNumsAutoReceptionist` and `unassignAPhoneNumAutoReceptionist`, matching these paths in order:

```
POST   /phone/auto_receptionists/{autoReceptionistId}/phone_numbers
DELETE /phone/auto_receptionists/{autoReceptionistId}/phone_numbers
DELETE /phone/auto_receptionists/{autoReceptionistId}/phone_numbers/{phoneNumberId}
```